**What do the predefined agent entries look like in a Managed Agents `BetaManagedAgentsMultiagentWorkflowsEnabled` object? Plain IDs?**

They are objects, not plain IDs. In the Claude Managed Agents `BetaManagedAgentsMultiagentWorkflowsEnabled` object, `predefined_agents` is an array of `BetaManagedAgentsAgentReference` objects. Each one stands for a saved agent that a workflow run's plan can use, resolved to a specific version. A reference has three fields: `type`, which is `"agent"`, an `id` string, and a `version` number in int32 format. With a placeholder ID and a sample version, an entry looks like this:

```json
{"type": "agent", "id": "<agent id>", "version": 1}
```

The separate params type for this setting does accept an agent ID string as an entry.